**`client.organization.federation.rules`: create and list (Anthropic TypeScript SDK)**

`client.organization.federation.rules` is the namespace of the Anthropic TypeScript SDK that manages an organization's federation rules, where `client` is the SDK client. Its `create` method takes a params object, sends POST /v1/organizations/federation_rules, and returns the rule as a `FederationRule`. Its `list` method also takes a params object, sends GET to that same path, and returns a `FederationRulesPageCursor`. In the signatures below, the arrow marks the return type.

```
client.organization.federation.rules.create({ ...params }) -> FederationRule
client.organization.federation.rules.list({ ...params }) -> FederationRulesPageCursor
```